A malicious schema can serve as a Denial-of-Service vector against a validator when checking it costs too much. To prevent that, Model Context Protocol (MCP) 2026-07-28 implementations SHOULD set reasonable limits, for instance on how deep a schema may nest, on how many subschemas it may contain in total, or on how much time one validation may take. The JSON Schema features behind the cost are `$defs` and the composition keywords: `anyOf`, `oneOf`, `allOf` and `if`/`then`/`else`.